`claude_science_enabled` is one of several Boolean settings for the standalone Claude Science desktop app that the Compliance API returns from `GET /v1/compliance/organizations/{organization_id}/settings`, the endpoint that lists the settings currently in force for an organization. It reports whether that desktop app is on. The value covers the standalone app only: when it is false, members might still be able to use Claude Science in Claude.